A newly promoted software architect at a manufacturer is told to scope a project that colleagues describe as translating the old code into a newer language. He wants to know whether swapping languages is all that is on offer when AI coding tools do part of the work.

According to Anthropic's Code Modernization Playbook, it is more than that. The playbook's term for this kind of work is agentic code modernization, and it says the approach "transcends simple language migration." It describes the approach as a fundamental transformation of three things: how organizations build their software systems, how they maintain them and how they evolve them. Read that way, a move to a new language is only part of the architect's scope, and the playbook's definition also covers the upkeep and later change of the systems.